**Tool has six parameters, four have sensible defaults. What goes in `required`?**

Just the two without defaults, assuming the tool truly can't run without them. In a Claude API tool's `input_schema`, the `required` array is for parameters that are truly required. Everything else should be optional with a default. A weather tool shows the pattern: it defines both `location` and `unit` under `properties` but lists only one as mandatory.

```json
"required": ["location"]
```

Your four defaulted parameters stay under `properties`, each with its own description, and are simply left out of `required`.